**Listing a Zoom partner's paid subscriptions**

A Zoom partner that wants its paid subscriptions sends a GET request to the path `/commerce/subscriptions`, appended to the Zoom Commerce API base URL `https://api.zoom.us/v2`. The path template has no placeholder to fill in:

```http
GET /commerce/subscriptions
```

According to the Commerce endpoint inventory in the partner-built Zoom plugin for Claude (repository anthropics/knowledge-work-plugins), the summary of this call is "Gets paid subscriptions for a Zoom partner." Its operation ID is `getAllSubscriptions`.